# Glossary: Resumable Messages

**Resumable Messages.** A feature that lets one assistant turn span several requests. It is in beta on select models and needs the `resumption-2026-10-08` header. On the Claude API, support covers Claude Opus 4.8 and Claude 5 and later models. The set of models on a cloud platform might be smaller.

**Earlier model.** A model that predates the supported ones. It accepts a request that enables the feature, yet it can pause nowhere except directly after a server tool call or result.

**Resumption token.** The value that a client sends back so that Claude continues a paused turn.

**`stop_details.resumption`.** The field that holds the token when its type is `available`. It isn't on every response: at `end_turn` or `tool_use`, for example, it is missing entirely.

**`stop_reason`.** The value to check once no `available` token is present. A value such as `end_turn` says that the turn has finished. Six values call for their own handling instead: `tool_use`, `refusal`, `model_context_window_exceeded`, `max_tokens`, `server_timeout` and `pause_turn`.

**Server timeout.** One of the points at which the API can pause a turn and return a token. An application whose requests can't run for 60 minutes shortens it to get the pause earlier.

**`replayed: true`.** A marker in the stream of a resuming request. The block that was incomplete is sent again from its start, and the marker identifies that repeated output. Use it to skip text in the display that the reader already saw. It doesn't affect assembly: the block is built from every delta, marked or not.